**Q: Paying frontier-model prices for an agent to read piles of web pages feels wasteful. Is there a known pattern for splitting that work between models, and how would I keep the fan-out from blowing up costs?**

The July 2026 Claude Cookbook recipe "Orchestrator pattern: big models for planning, small models for execution" addresses both points. Using the Claude Managed Agents multiagent config, a frontier model acts as orchestrator and does the planning and synthesis, while cheap search workers handle the token-heavy web reading in parallel threads. Cost is metered and attributed with per-thread `usage.list_cost`. A session budget, whose amount is in cents ("500" is $5), serves as the guardrail on fan-out. The recipe also compares the team against a rigor-matched solo-frontier control with real bills.